# Five Building Blocks of Claude Workflows Compared

Anthropic's article "Skills explained" (March 5, 2026) compares five components. Skills are folders of instructions, scripts and resources. Prompts are the instructions a person gives Claude during a conversation. Projects are self-contained workspaces with their own chat histories and knowledge bases. Subagents are specialized assistants that handle discrete tasks and return results to the main agent. MCP, the Model Context Protocol, is an open standard for connecting to external systems.

| Component | Provides | Contains | Code? | Loads | Persists |
|---|---|---|---|---|---|
| Skills | Procedural knowledge | Instructions + code + assets | Yes | Dynamically, as needed | Across conversations |
| Prompts | Moment-to-moment instructions | Natural language | No | Each turn | Single conversation |
| Projects | Background knowledge | Documents + context | No | Always in project | Within project |
| Subagents | Task delegation | Full agent logic | Yes | When invoked | Across sessions |
| MCP | Tool connectivity | Tool definitions | Yes | Always available | Continuous connection |

## Reading the table

The code column splits the five into two groups. Skills, subagents and MCP can include code, while prompts and Projects cannot.

Two components carry knowledge, but of different kinds: a Skill holds procedural knowledge, and a Project holds background knowledge. They also load differently, since a Skill arrives only as needed and Project content is always present within its project.

Prompts have the narrowest persistence of the five, lasting for a single conversation.